Reading through a branch, a code reviewer finds a way of reaching a helper agent that seems to have been replaced, and he wonders whether someone forgot to clean up.

In the support-desk as-tool run of Anthropic's anthropics/single-agent-loop-kit repository, dated 2026-10-09, the leftover was deliberate. The run changed the `diagnostics` subagent so that it is called as a tool. Step 4 of the kit's process says to delete the old delegation route once such a change is kept, but the person chose to leave it, so that the branch stays exactly what was scored (commit 52251d4).

As a result, `run_subagent` and the `delegate` dispatch still work for `diagnostics` in `app/orchestrator.py`. The router's enum, the list of agents that its `delegate` tool names, no longer offers `diagnostics`. The plan lists the old route as left open after the keep decision.